Four Zoom Marketplace settings have to be edited whenever a Zoom App's local development address changes: Home URL, Redirect URL, OAuth Allow List and Domain Allow List. That happens after each restart when the address is a free ngrok URL, since those URLs do not survive a restart. The zoom-apps-sdk skill in the partner-built Zoom plugin lists this among its gotchas from real development and says a paid ngrok plan is worth considering for a subdomain that stays the same.